**Three uses of "read-only" in Claude Tag, and which one governs API edits**

The phrase turns up in three unrelated places. In claude.ai, a **Read-only** label on a Bundle's domain entry refers to its allowed methods and says nothing about whether it can be edited. Claude Tag also has a read-only mode, which is a separate feature. The third use concerns entries with settings that the Claude Tag API (beta, Claude Enterprise organizations only) can't set, which reject updates and deletes with `domain_read_only`. That one is reported by the entry's `read_only` field.